**Comparing feedback between customer segments in Claude**

*Got the overall themes. Can Claude split them by customer type?*

It can, as a follow-up in the same conversation after the initial feedback analysis. Ask Claude to break the results down by meaningful groups, and it identifies which issues matter most to each segment. That helps you prioritize high-value users or groups with unique needs. To compare enterprise customers with small and medium-sized businesses (SMB), try:

```
Take the top three pain points and show me how they differ between enterprise and SMB customers. Are we solving the right problems for our highest-value segment?
```

The same request works with whichever groups are meaningful for your product.